A warehouse-inventory agent fetches large stock reports. Its developer reasons that pulling them in small batches across an afternoon, all from one script, will give each batch a fresh size allowance.

Spacing the batches out won't do that. In Claude Managed Agents with async tools (beta, header `managed-agents-2026-04-01`), a script is what the agent starts in order to make tool calls, and two kinds of limit accumulate for as long as it lives: those on the script's output and those on the results of its calls. The tenth batch counts together with the first nine.

Turning on async tools doesn't raise these limits either. The value of every limit stays as it was, with a single exception, which is the time limit for a call that becomes an MCP Task. Plan the report sizes against the script's lifetime total.